On-demand compaction (Claude API beta `compact-2026-09-04`) doesn't require the conversation to pause while the summary is being written. During that time, the application goes on taking turns against the full, unsummarized history. One restriction applies while the compaction request is in flight: nothing that was already sent may be edited.